**Q: I'm new to Zoom development and my web meeting embed returns numeric errors. Do the numbers follow any pattern?**

They do. The Zoom plugin, a partner-built Claude plugin for planning, building and debugging Zoom integrations, lives at `partner-built/zoom-plugin` in Anthropic's knowledge-work-plugins GitHub repository. Its meeting-sdk skill includes an error-code reference for the Zoom Meeting SDK for Web, which sorts codes into six ranges:

- 0-2: general/success
- 3000-3999: meeting validation
- 4000-4999: connection status
- 6000+: system/service
- 10000+: SDK version
- 13000+: Simulive

The range tells you where to look first. A code such as `3004` falls under meeting validation, while `4001` falls under connection status.